**Common misconception: "We can upgrade our Claude CMEK RSA key to AES in place"**

A team already uses an RSA key in Azure Key Vault as its customer-managed encryption key (CMEK) for Claude. Someone learns that Anthropic strongly recommends 256-bit AES and proposes rerunning the key creation command with the existing key's name and `--kty oct-HSM --size 256`.

**Why this is wrong.** In `az keyvault key create`, a name that is already taken adds a new version to the existing key. Here that would put an AES version on the RSA key, which you must not do: moving an existing key to AES isn't currently supported.

**What the recommendation covers.** It applies to every *new* key. RSA remains supported.

| `--kty` | Key | Size | Vault tier |
| --- | --- | --- | --- |
| `oct-HSM` | AES, hardware-protected | 256-bit | Premium |
| `RSA-HSM` | RSA, hardware-protected | 3072-bit or larger | Premium |
| `RSA` | RSA, software-protected | 3072-bit or larger | Standard or Premium |

**Creating a new key correctly.** Give it a name that no other key in the vault has:

```bash
az keyvault key create \
  --vault-name <your-vault-name> \
  --name <your-key-name> \
  --kty oct-HSM --size 256 \
  --ops wrapKey unwrapKey \
  --tags anthropic-org-<ORGANIZATION_UUID>=true
```

The `--ops` flag limits this AES key to wrapping and unwrapping, and `<ORGANIZATION_UUID>` is the Anthropic organization ID in lowercase. For a new RSA key, change only the type and size: `--kty RSA-HSM --size 3072` works in a Premium vault, and `--kty RSA --size 3072` works in any vault.